**Q: I upgraded the Claude Agent SDK for Python and now see a log warning about a CLI being stopped while it was still running. Is this new?**

Yes, if your upgrade crossed version 0.2.194. That release of the Python SDK began logging a warning whenever the SDK has to stop a CLI that is still running. It arrived together with the `wait_for_background_agents` option, which deals with a related problem: background work started by Claude could be silently lost on `disconnect()`. If your agent uses background sub-agents, enabling `wait_for_background_agents` makes `receive_response()` keep reading after a `ResultMessage` while those sub-agents are still running, yielding their results as they finish.